A few tens of input tokens per append is the cost Anthropic gives for reminding a Claude computer use agent about its tools mid-session. The reminders are injected lightly into context and do not rewrite the system prompt. They do add a risk of invalidating the prompt cache, so Anthropic advises developers with a long system prompt or precisely placed cache breakpoints to judge whether the gain justifies that risk. The advice, dated May 13, 2026, covers two experimental nudges: the batch reminder and the advisor reminder.